A network engineer supports several Model Context Protocol (MCP) deployments and has ideas about how messages travel between client and server. He doesn't write tools or manage resources; his concern is the layer that carries the protocol, and he asks which group owns its future.

The answer is the MCP Transports working group. Its focus is evolving transport bindings and transport-adjacent protocol architecture, so it takes in both the bindings themselves and the architectural questions that sit next to them. Kurtis Van Gent and Shaun Smith are the leads, and the Discord channel is `#transports-wg`. Transports runs under a charter that sets its scope, leads, and operations, as every MCP working group does.